Uploading a PDF through the Files API is convenient for repeated use with Claude and keeps request payloads small, but it changes the data handling terms. A file supplied that way falls outside an eligibility that holds when the PDF is sent inline in a Messages API request to `/v1/messages`. The eligibility in question is HIPAA eligibility for PDF support, which is limited to the inline route.